**Q: All my MCP tools pass with valid inputs in the MCP Inspector. Am I done testing?**

Not yet. Make each tool fail on purpose, because a failed call sends Claude an error message from the MCP server, and you want to read those messages before a user hits one.

Two kinds of failure explain themselves. Send an invalid input, such as `tomorrow` for a `day` field that expects a date, and the Inspector shows an error naming `day` and saying it should be a valid date. Try `book_room` with a room that doesn't exist, and you see the message the developer wrote, such as "No room has the ID 7". In both cases the cause is stated in the error message itself. When a message gives no reason, check the server's log.